An access token can stand in for an API key on one kind of Claude Compliance API request: the flagged message read, which belongs to the Safety Cases API. When that read sends an access token, no key is needed. The token has its own failure mode, since a token that is invalid, expired or revoked makes the read return a 401 error. In that situation the token is the credential that failed, not a Compliance Access Key or Admin API key.